**What prep do legal PDFs need before summarization?**

*I've got a folder of lease PDFs that I want Claude to summarize. Is there anything I ought to do to them first, or do I go straight to writing the prompt?*

Prepare the data before you summarize anything. In Anthropic's legal summarization workflow, that means extracting the text from each PDF, cleaning it, and making sure it's ready for Claude to process.

Anthropic's example, which works on a sample sublease agreement, performs two cleaning steps after extraction. It removes page numbers first, and then it removes extra whitespace. The Python version does the extraction with the `pypdf` library and the cleanup with regular expressions. The cleaned string is the document text that later goes into the summarization prompt.